**`font-heading-<size>-size` and `font-heading-<size>-line-height`**

The `font-heading-<size>-size` tokens set heading sizes in an MCP App, an interactive interface within a Claude conversation, and the host client delivers them as CSS custom properties. The sizes are xs 12px, sm 14px, md 16px, lg 20px, xl 24px, 2xl 28px, and 3xl 36px. The matching `font-heading-<size>-line-height` tokens are 1.4 for xs, sm, and md, 1.25 for lg and xl, 1.1 for 2xl, and 1 for 3xl.

```css
.my-app h1 {
  font-size: var(--font-heading-xl-size);
  line-height: var(--font-heading-xl-line-height);
}
```